**Which Python SDK release covers connectors and the IP allowlist**

Reading the IP allowlist, replacing it, or calling the repositories and plugins endpoints of a Claude Tag Bundle from Python all depend on one release of Anthropic's SDK. The same is true of three Admin API resources for connectors: Connectors, Connector Requests and Connector Request Blocks. Each of these arrived on 2026-12-09 in version 2.19.0 of the Anthropic Python SDK.